Marketing copy for a browser-extension repair service is about to claim that its underlying model, Claude Opus 5.5, tops the public SWE-bench Pro leaderboard. The developer's evidence is the mid-90s solve rate in Anthropic's cost measurements for Opus 5.5 at `high` effort. The claim has to go.

Those scores come from a subset of the coding benchmark that Anthropic selected for compatibility with its own evaluation harness: 482 problems, counted over 478 for Opus 5.5 comparisons. They are not comparable to the public leaderboard. They are not comparable to the SWE-bench Pro results in the Claude Opus 5.5 system card either, which come from runs at `max` effort on a different problem set.

The measurements serve as a guide for weighing models and effort levels on cost. For a statement about the repair service, the developer needs results from the service's own tasks.